An editor on a research desk sends back a draft because its three forecast cases have numbers but no explanation. The author asks what each explanation is supposed to cover.

The initiating-coverage skill in Anthropic's anthropics/financial-services repository (equity-research plugin) answers this in Step 8 of Task 2, where it tells Claude to document scenario rationale on the Scenarios tab:

```
- Bull case: [Describe optimistic but achievable assumptions]
- Base case: [Describe most likely scenario]
- Bear case: [Describe downside risks and triggers]
```

Each case has its own brief. The bull case sets out assumptions that are optimistic yet still achievable. The base case describes the most likely scenario. The bear case names both the downside risks and their triggers. These notes accompany the tab's scenario assumptions table and scenario output table.